A per-user OpenSSH client, named in `sshClientPath` with a `%LOCALAPPDATA%\` path, makes Claude Desktop's SSH connection on Windows only if the app runs without administrator rights. The path must also resolve, with every link and junction followed, to a file in `AppData\Local` under the signed-in user's profile folder. Claude Desktop (4.4212.0 or later for this feature) checks where the client is, not who can write to its folder, so administrators must make sure that no other user can.